**Q: Finance wants cost figures and engineering wants usage figures from Claude Platform on AWS. Can those be granted separately?**

They can, because the Usage and Cost Analytics API has one AWS IAM action per route. Grant finance `aws-external-anthropic:ListAccountCost`, which authorizes `GET /v1/organizations/analytics/cost`. Grant engineering `aws-external-anthropic:ListAccountUsage`, which authorizes `GET /v1/organizations/analytics/usage`. A principal that needs both reports needs both actions.

CloudTrail logs calls to these two routes as Data events. That differs from the workspace, external key and telemetry destination routes under `/v1/organizations/`, which are Management events.